`cleanupIds: false` is the optimization setting to include in a prompt when Claude builds an app from the SVGs in the npm package `@ebi-gene-expression-group/anatomogram`.

```
cleanupIds: false
```

Those SVGs have UBERON ontology IDs embedded, and the IDs are how the app targets elements. Optimization strips them unless this setting is in place, so the prompt should tell Claude to apply it when optimizing the files.